`Anthropic::ArrayOf[T]` defines a typed array in an Anthropic Ruby SDK structured output model, the `Anthropic::BaseModel` subclass that describes the JSON schema for Claude's response. `T` is the element type. Array-level constraints are not passed to `ArrayOf` itself: `min_items:` and `max_items:` go as keywords on the `required` or `optional` call that declares the field.

```ruby
required :numbers, Anthropic::ArrayOf[FamousNumber], min_items: 3, max_items: 5
```